**Q: Where do the elements in a /claim-chart civil chart come from? Can I supply my own?**

You can. Civil mode of the `/claim-chart` skill in Anthropic's claude-for-legal repository loads elements by three paths. The first is the template library, `references/element-templates.md`, in the skill's directory. The second is custom: you define the elements, or you paste a jury instruction, a statute or a count from the complaint to be parsed into numbered elements. The third is affirmative defenses. Elements and pattern-instruction language vary by jurisdiction, so the template library serves only as a baseline. The controlling pattern instruction or statute controls.